**Q: Docker Compose, Claude Enterprise MCP tunnel. How do I feed the setup token to `setup`, and how do I know it worked?**

Pass it through an exported `API_TOKEN` variable. From the install's deployment directory, run this and paste the token at the prompt:

```bash
(
  printf 'Setup token: '; read -rs API_TOKEN; echo
  export API_TOKEN
  docker compose run --rm -T -e API_TOKEN setup </dev/null
)
```

A successful run's log ends with `init completed successfully`. The setup component writes its certificate authority (CA) and the proxy's server certificate to `data/`. It also keeps any CA it finds there, so when your goal is replacing a setup-created CA, the stored one must already be deleted.